Site reliability engineer Omar keeps his team's monitoring setup in code. He wants the place where his Anthropic organization's monitoring data is pointed to be defined, read back and edited from the same TypeScript project.

Telemetry destinations in the Anthropic TypeScript SDK serve this purpose through `client.organization.telemetryDestinations`. Three methods each return a `TelemetryDestination`:

```ts
await client.organization.telemetryDestinations.create({ ...params });
await client.organization.telemetryDestinations.retrieve(destinationID);
await client.organization.telemetryDestinations.update(destinationID, { ...params });
```

`create` sends POST /v1/organizations/telemetry_destinations. `retrieve` sends GET /v1/organizations/telemetry_destinations/{destination_id} and takes only the destination ID. `update` sends POST to /v1/organizations/telemetry_destinations/{destination_id} and takes the ID followed by a params object. In all three calls, `client` is the SDK client.